An email-summarizing service throws away the credit token whenever a retry after a refusal fails, then resends the request with no token. That home-made rule also triggers on this response, a 529 `overloaded_error`:

```text
fallback_credit_token: redemption temporarily unavailable
```

Discarding the token here gives up a saving too early. Fallback credit, in beta on Claude Platform (header `fallback-credit-2026-07-01`), uses the token so that a retry on another model doesn't pay to cache the conversation twice. The 529 says only that the token can't be checked right now.

The service should send the same request, with the same token, within the 5 minutes that the token lasts. An Anthropic SDK retries the 529 status automatically, so code built on one gets that behavior for free. Once more than 5 minutes have passed, the API returns `fallback_credit_token: has expired; retry without it`, and the token should then be dropped.